A nonprofit's sole systems administrator connected the team's Slack workspace in claude.ai months ago. Now she wants it under Terraform, and she wants to see its saved settings before changing anything. The Anthropic Terraform provider (public beta) lets her do this, because its `anthropic_beta_claude_tag_slack_workspace` resource supports the `terraform import` command:

```shell
terraform import anthropic_beta_claude_tag_slack_workspace.example_beta_claude_tag_slack_workspace '<id>'
```

Importing first matters. A workspace can already store settings, and the first apply clears any stored `enabled`, `instructions`, `model`, `environment_id` and `guest_policy` that the resource's `settings` leaves out, without the plan listing them. A cleared setting becomes inherited, and its old value cannot be restored. After the import she runs a plan to see what is stored, then adds each value she wants to keep to `settings`.